`@opentelemetry/exporter-trace-otlp-http`, an exporter used to send Anthropic TypeScript SDK spans, needs from version 0.300.0 a newer `@opentelemetry/api` than `@opentelemetry/sdk-trace-node` allows. Importing it can then fail with "Named export 'SeverityNumber' not found". To keep `@opentelemetry/sdk-trace-node`, install an earlier exporter:

```bash
npm install @opentelemetry/exporter-trace-otlp-http@"<0.300"
```

To run the latest exporter, replace `@opentelemetry/sdk-trace-node` with the packages below and set up your tracer provider with them:

```bash
npm install @opentelemetry/api @opentelemetry/sdk-trace @opentelemetry/context-async-hooks @opentelemetry/core
```